**We save conversations to a database that strips whitespace from JSON and returns object fields in its own order. Is the stored thinking unusable after a reload?**

No, that round trip is safe as far as the prefix check goes. On models with preserved thinking, such as Claude Sonnet 5.6 and Claude Fable 5.2, the prefix check verifies that `system`, `tools`, and earlier messages still match what preceded each thinking block. The Claude API does this on parsed JSON, not on the text of the request, so JSON formatting and key order aren't compared.

Confirm that your storage layer keeps the content itself intact. Changing, inserting, moving, or deleting an earlier message does count as a change, whatever the message's role.